**Questions and answers about the Hostinger Connector**

*Does the Hostinger Connector plugin for Claude Code need local software?*
It does not. The plugin links Claude to a remote MCP (Model Context Protocol) server belonging to Hostinger, so there is no local server to run, and neither Node.js nor npm has to be installed on your machine.

*Can it deploy a Node.js app even so?*
Yes. Node.js apps are among its one-prompt deployments, and they are built on Hostinger.

*Which other projects deploy with a single prompt?*
Static sites do, and so do WordPress plugins and themes. A full WordPress site can be imported the same way. On the Agency Plan, the plugin deploys static and PHP sites.

*Is it useful for email or store work?*
Claude can use it to manage Hostinger mailboxes and online stores. Email marketing contacts, subscriptions and orders are also within its reach.

*What commands must a user learn?*
There are none to memorize. The plugin's marketplace listing says that you describe what you want and Claude picks the right tool or deployment skill.

*What does a request look like?*
The listing gives four examples. Two concern deployment: "deploy my static site to Hostinger" and "deploy this Next.js app to example.com". A third changes DNS: "create an A record pointing example.com to 1.2.3.4". The fourth asks for data about a VPS (virtual private server): "show VPS metrics for the last 24 hours".